# SDK/Core Versus Agent/Logic in a Code Map

In the code-map template of Anthropic's Playground plugin, every component in an architecture diagram is a node assigned to a layer, and the light-theme palette gives each layer its own fill. Two of those layers are compared here.

**SDK/Core** covers core libraries and SDK wrappers. Its nodes are filled with #f3e8ff, named purple-100.

**Agent/Logic** covers business logic, agents and processors. Its nodes are filled with #dcfce7, named green-100.

A library wrapper is therefore purple, while an agent or processor is green.

The template names seven example topics for code map playgrounds: a codebase architecture explorer, a microservices map, a React component tree, API architecture, an agent system, a data pipeline, and plugin/extension architecture. The last three give a way to see the two layers in use.

- An **agent system** map shows prompts, tools, skills and subagents. Agent nodes match the description of Agent/Logic, and any SDK wrapper drawn alongside them would take the SDK/Core purple.
- A **data pipeline** map shows sources, transforms, sinks and scheduling. Processors in such a diagram match the green layer's description.
- A **plugin/extension architecture** map shows core, plugins, hooks and events. Core libraries in it match the purple layer's description.

Layers can also be toggled with checkboxes, so a viewer of any of these maps can hide nodes by layer and focus on one part of the system.